**Is there one shared Anthropic ledger behind Access Transparency, or does each customer get its own?**

*I read that these events can be checked cryptographically, and I want to know what structure I'd be checking against.*

Each organization gets its own. Once Access Transparency (available to eligible customers) is enabled, Anthropic maintains a transparency log for your organization. It is a Merkle tree, so a single root hash commits to every entry. Entries are only ever appended, and the record is cryptographically signed. It holds the two Access Transparency event types, `anthropic_access` and `cmek_preserve`. With it you can verify that no event was removed or altered after it was committed to the log. The feature is in beta, so its endpoints and response shapes can change.